**Where a Claude Agent SDK agent can be deployed**

Docker, cloud and CI/CD are all deployment targets for agents built with the Claude Agent SDK. You might first run an agent locally with `python agent.py` or `npx tsx agent.ts` and later want it running in a Docker container or as part of a CI/CD pipeline. The Claude Agent SDK documentation covers that move under the name Hosting.